**Q: Tunnel certificate endpoints in the Claude API: what are they, and what's their status?**

A: There are four, all under `/v1/organizations/tunnels/{tunnel_id}/certificates` in the Claude API's beta Organization endpoints, and Anthropic's API reference marks each of them Deprecated.

```
POST /v1/organizations/tunnels/{tunnel_id}/certificates
GET  /v1/organizations/tunnels/{tunnel_id}/certificates
GET  /v1/organizations/tunnels/{tunnel_id}/certificates/{certificate_id}
POST /v1/organizations/tunnels/{tunnel_id}/certificates/{certificate_id}/archive
```

The first is Create Tunnel Certificate and the second is List Tunnel Certificates; they share a path and differ only in HTTP method. The third, Get Tunnel Certificate, adds a `certificate_id` to fetch a single certificate. The fourth, Archive Tunnel Certificate, is a `POST` to that certificate's path plus `/archive`. The parent tunnel endpoints are deprecated as well.